Getting code from a local Claude Code session into a project takes steps on both sides of the move. Beforehand, push the session's branch and add its repository to the project; once the session has moved, give Claude the name of that branch. These steps are needed because the desktop app leaves out the folder's code and text files, along with tool output, when you choose **Move to project**. The Projects feature is currently in public beta.